**Who can get a record of Claude conversation content**

A company on a Claude Enterprise plan that wants a record of what is said in Claude chat has a generally available option, and so does a Claude Platform customer. The exception on the Enterprise side is Public Sector organizations, which are excluded from general availability for Claude chat. The feature that provides this content record is the Compliance API.